To confirm that an API connection works, a health check can verify account identity, approved scopes, selected resources and a real data response while staying bounded and read-only. Designing a check of that kind is the task assigned to `api-connection-validation`, one of the skills in the API Connections - Automations.app plugin on the Claude marketplace.